December is peak season for a gift-recommendation site, and its lead developer fears that setting up Claude through Google Cloud now would switch off the current integration or start a countdown.

Neither happens. Setting up Claude Models on Google Cloud (Anthropic managed), the Claude API run by Anthropic and reached through a Google Cloud project, creates a new Anthropic organization. It is independent of the existing one, and the two can serve traffic in parallel. The existing organization keeps its current billing.

The team therefore picks its own schedule and can move workloads gradually. It might send an internal tagging job to the new organization this month and leave shopper-facing recommendations where they are until January. Before any production traffic shifts, the developer checks the rate limits for Claude Models on Google Cloud (Anthropic managed).